**I've used Claude Code for a while and like seeing how other builders work. Did Kostiantyn Vlasenko share his Claude workflows anywhere?**

By his own account, he shared them on Threads. In the Claude Code Day Zero Questionnaire, the set of founder questions in Anthropic's profile of May 1, 2026, the creator of the stress management iOS app Respiro said he actively ran a Threads account. He used it to share what he was building, his experiments and his Claude workflows, and to help others set up their own systems. Vlasenko mentioned the account while answering a question about how many browser tabs he had open.